# Review comments on a rollout plan for Claude's Microsoft 365 connector (Enterprise plan)

> *Plan: "Enable the connector for everyone at once, since there is no way to test with a subset."*

A subset is possible, and app assignment is the recommended approach. After an Owner enables the connector in organization settings and a Microsoft Entra Admin completes pre-consent setup, use Microsoft Entra Enterprise App assignment to restrict it to chosen users or groups, then expand the groups progressively.

> *Plan: "App assignment and Conditional Access will also govern personal Outlook.com connections."*

They won't. Personal accounts use separate Microsoft applications that accept only personal accounts, with no involvement of the tenant's applications or consent. Each person consents alone, with no admin step, and those Entra controls don't apply. The personal option appears on Free, Pro, Max, and Ultra plans, not on Team or Enterprise.

> *Plan: "Claude will post project updates in Teams and manage channel membership."*

Only the first half works. Claude can send a chat message, post or reply in a channel, or start a new chat. It can't modify Teams settings, memberships, or permissions. Add a step for an admin to enable write tools, which work or school accounts require.

> *Plan: "Staff can search their full mail history."*

Search covers the primary mailbox, its Archive folder included, and accessible shared mailboxes. Messages that a retention policy moved to the separate Online Archive (In-Place Archive) mailbox aren't returned.

> *Plan: "Count label-blocked requests from Claude's audit logs."*

Content refused by label blocking doesn't produce a separate event in Claude's audit logs. For Enterprise organizations, the audit logs do record changes to blocked labels and the connecting or disconnecting of a Microsoft Entra tenant.